**What is `access_policies` in the Claude for Office add-in? I keep seeing it in the Microsoft 365 install plugin.**

It is the add-in's access-control mechanism going forward. You configure it with the claude-for-msft-365-install plugin, which lives in Anthropic's anthropics/financial-services repository on GitHub. The value is a JSON list of allow/deny statements in an IAM shape, and together they decide which add-in features are available and under what conditions. Each statement has an `effect` of `"allow"` or `"deny"`, an `action` naming the feature, and optionally a `resource` that limits it to certain documents. The plugin's access-policies command walks an admin through building that list.